**Flagging something that shouldn't have appeared**

Priya, a librarian, keeps a daily trivia tile on her iPad that Claude made for her. One morning it shows content she finds objectionable, and she wants to flag it rather than just look away.

Home Screen widgets that Claude makes in Claude for iOS, in beta on the Pro, Max, and Ultra plans, have a reporting option called "Report content." Priya can reach it in two ways. She can open the widget in Artifacts in the Claude app, or she can tap the widget on the Home Screen, taking care to tap outside its buttons. From either starting point, she taps "···" and then "Report content."